**`handleMeetingEnded`**

`handleMeetingEnded` handles the `meeting.ended` webhook in the partner-built Zoom plugin's meeting-events example (anthropics/knowledge-work-plugins). It sets the meeting's status to `ended`, stores `end_time` and `duration` (in minutes) from `payload.object`, and starts post-meeting processing. Like the participant joined and left handlers, it acts only when state for that meeting already exists in the in-memory `meetingState` map.

```javascript
const state = meetingState.get(meetingId);

if (state) {
  state.status = 'ended';
  state.end_time = object.end_time;
  state.duration = object.duration;
  await processMeetingRecords(meetingId, state);
}
```